**Why stream events can miss a Claude Fable 5 fallback**

A streamed turn can be answered by Claude Opus 4.8 without a single fallback event reaching the client. Under server-side fallback (beta on the Claude API and Claude Platform on AWS, retrying classifier-blocked Claude Fable 5 turns), that happens when the fallback model serves the stream directly. Watching for `content_block_start` events with a `fallback` block therefore finds only in-stream switch points. A check that holds in every case is the one used for non-streaming responses: look for an entry of type `"fallback_message"` in the per-attempt usage. Python SDK code gets it from `usage.iterations` on the final message:

```python
final = stream.get_final_message()
iters = getattr(final.usage, "iterations", None) or []
```